Should a configuration spell out something that the platform would turn on anyway? For one setting in the Claude Managed Agents beta, the recommendation is yes. An agent created as, or switched to, the `multiagent_20261001` type is able to start workflow runs without the developer asking for it, because dynamic workflows are on by default there. Developers are advised not to lean on that default and to state the choice in the agent configuration, in the `workflows` field.